Word from Anthropic is what decides whether the enrollment link you create for an end customer's Claude Platform user profile also serves as their starting point for a data retention application. If Anthropic has told your platform that customers apply from this Verification Portal link, they do. The application concerns zero data retention (ZDR), which carries its own conditions and is reported in a status field specific to it.